# Troubleshooting: Null Fields in Get Skill Usage Rows

**Applies to:** the Claude API call `GET /v1/organizations/analytics/skills`, available to Claude Enterprise organizations with a `read:analytics` API key.

**Symptom:** fields in the `data` array come back as null. A null means the value is not reported for that row, which differs from zero.

**`enable_count` is null.** This claude.ai-only field counts, across the whole organization, the distinct accounts that enabled the skill on the requested day. It disappears when enable reporting is not enabled for the organization, when `group_by[]` or `filter[]` scopes the request to `user_id`, `rbac_group_id` or `product`, and when `starting_date`/`ending_date` request a rollup. For the last two causes, query one `date` without those scopes.

**`invocation_count` is null.** Invocation reporting is not enabled for the organization. Where it is enabled, the field gives total uses of the skill (not users), and a date range returns their sum.

**Both `estimated_overage_spend` and `attributed_list_price` are null.** Either spend reporting is not enabled for the organization, or the row is an `office_agent` product cut dated before 2026-06-18, the day Office Agent attribution data starts.

**Only `attributed_list_price` is null.** Check whether the row is a `chat` product row. claude.ai chat has no request-level attribution, so the field draws only on Claude Code, Cowork and Office Agent. An ungrouped row covers just that share and is null when no attributable usage exists.

**`currency` is null.** Both amounts are null. If either is populated, this uppercase ISO-4217 code is always "USD".

**The amount is "0".** For `estimated_overage_spend`, no overage spend was attributed. For `attributed_list_price`, attributable usage existed, but none of it went to this skill. Amounts are decimal strings in cents, so "1250" is $12.50.